A developer building a crossword-setting assistant in Rust notices something odd after reopening a broken connection to the agent. New clues arrive, yet the ones written during the gap never show up. Is there a second way to read what the agent did?

There is. In the Rust SDK's beta support for Claude Managed Agents, the events resource has two readers:

```rust
let events = client.beta().sessions().events();
let mut stream = events.stream(&session.id).await?; // later events only
let history = events.list(&session.id).auto_pager(); // the session's history
```

`stream` is live and delivers only what happens after it is opened, which explains the missing clues. `list` with `auto_pager()` reads the session's event history. A lossless reconnect, one that recovers everything from the gap, needs the pair: reopen the stream, read the history, and skip event IDs that were handled earlier.